# Decision guide: Claude artifacts under special organization configurations

Before turning on artifact features in Organization settings > Artifacts on a Claude Team or Enterprise plan, match your organization's setup to the cases below.

**The organization has a HIPAA-ready configuration.** An Owner can turn on Claude Docs, Slides, Design, Data, and Motion (beta) after accepting the terms. None of them is covered under the Business Associate Agreement (BAA), so keep protected health information (PHI) out of them.

**The organization uses customer-managed encryption keys (CMEK).** Artifacts are available.

**The organization has zero data retention (ZDR) for Claude Code.** Users get artifacts in chat and Cowork, and ZDR doesn't cover those artifacts. Claude Code itself doesn't offer artifacts in this setup.

**The organization is an Education or K-12 organization.** Email invitations aren't available. An email invitation brings named people from outside the organization into one specific artifact. It differs from external sharing, which publishes an artifact that any outsider holding the link can open, and the two features have separate settings.

**The organization has data residency requirements.** Claude Design doesn't currently support them.

Persistent storage of uploads is worth weighing alongside these cases. When users create designs and docs, they may upload design assets, brand guidelines, screenshots, and similar materials. Those files are stored persistently, and the data retention and deletion policies for them are the same ones that apply to other Anthropic products for organizations.